A weekly report for a hotel chain's housekeeping scheduler counts how often helper agents were refused an action. It has shown zero for a month, although some helpers clearly never changed the rosters they were asked to.

The report reads only the primary thread of a Claude Managed Agents multiagent session (beta). That stream does receive subagent requests needing the client, such as a call paused for approval or a custom tool call, cross-posted with a `session_thread_id` identifying the origin. Calls that the server denies under the `auto` tool permission, where the server makes the decision, are different: they are not cross-posted.

A denied call's event and its error tool result appear only on the subagent's own thread stream, and the subagent keeps running. To count denials, the report has to read each subagent's thread stream as well as the primary one.